# Worked example: one afternoon with Claude Tag in a shared channel

`#launch-partners` is a Slack Connect channel, meaning your Slack workspace shares it with another company. Claude Tag is on there, and the channel's **Respond automatically** setting is on. Priya works for your organization, and Tomas works for the other company.

1. **Priya posts a question without mentioning Claude.** With **Respond automatically** on, unmentioned messages from your members reach Claude, and it may choose to reply to some of them.
2. **Tomas posts a similar question at the top level, also without a mention.** Outside the threads Claude is part of, his message reaches Claude only as context. Claude doesn't treat it as a request.
3. **Tomas writes `@Claude what's the launch date?`** Claude answers. A reply in a thread Claude is already part of would have worked too. Both companies can read the answer.
4. **Tomas asks Claude to correct the date in the channel's notes.** Claude can do so, because it reads and changes those notes for anyone it answers there.
5. **Priya asks Claude to save the date to the workspace notes.** It can't. The channel's notes are its only memory in a Slack Connect channel, and workspace notes can't be read or saved.
6. **Tomas sends `@Claude !mute`.** Nothing happens, since `!help` is the only command open to the other company.
7. **Priya sends `@Claude !mute`.** This one is allowed. Your organization's members have five commands there: `!help`, `!mute`, `!unmute`, `!restart` and `!fast`. Any other command does nothing in the channel.